**No errors in the logs, yet a migration is due**

A service that sends a fixed thinking budget to Claude Sonnet 4.6 or Claude Opus 4.6 gets normal responses from the Claude API, so error monitoring gives no hint that anything needs attention. The sign is in the request body: a `thinking` object whose `type` is `"enabled"`. That value means the call relies on extended thinking, which these two models still run but have deprecated. Such a call belongs on the list of code to convert to adaptive thinking, the replacement mode.